A review is the result that risk detection keeps after examining an agent session for risky acts in self-hosted Claude Managed Agents. Reviews are held in your database and have no expiry. They also remain when the session itself is deleted. Setting `risk_detection.retention_age` and applying the change makes the server delete them after some time:

```yaml
risk_detection:
  retention_age: 672h
```

That deletion covers past checks as well, and you can't reverse it.